# How to Fill In a Minimal Project-Root CLAUDE.md

This procedure follows the Project Root (Minimal) template from the claude-md-improver skill in Anthropic's claude-md-management plugin. A CLAUDE.md file helps a Claude session understand a project.

1. Write the project name as the heading, with a one-line description beneath it.

2. Add Commands, a table with two columns, Command and Description, for the essential commands. The skill's recommended form has five placeholder rows:

```markdown
## Commands

| Command | Description |
|---|---|
| `<install command>` | Install dependencies |
| `<dev command>` | Start development server |
| `<build command>` | Production build |
| `<test command>` | Run tests |
| `<lint command>` | Lint/format code |
```

3. Add Architecture, which describes the project structure so that Claude understands where things live. The recommended form is a directory tree with a comment giving each directory's purpose:

```
<root>/
  <dir>/    # <purpose>
  <dir>/    # <purpose>
  <dir>/    # <purpose>
```

4. Finish with Gotchas, a list of non-obvious patterns, quirks and warnings. The template suggests three kinds of entry: something non-obvious that causes issues, an ordering dependency or prerequisite, and a common mistake to avoid.

Those parts complete the minimal template. When a project needs more, the Project Root (Comprehensive) template has the same name, description and three sections, and adds Key Files, Code Style, Environment and Testing. Key Files complements Architecture by listing important individual paths that Claude should know about, each followed by its purpose in the form `` - `<path>` - <purpose> ``.